**Q: Before I deploy the EFS storage setup file, what S3 bucket settings does it apply?**

The setup file for customer-owned storage, the Enterprise Frontier Safeguards (EFS, in beta) feature that keeps Sealed Safety Data in your own Amazon S3 bucket, comes from the Claude Console. It configures the bucket like this:

* Versioning is on.
* Default encryption uses the bucket's KMS key, which is named by its key ARN.
* S3 Bucket Key is on.
* Public access is blocked.
* ACLs are off, using `BucketOwnerEnforced`.
* S3 Object Lock is off.

The same file also adds lifecycle rules, S3 Inventory reports and a bucket policy. If you create the resources another way, they need to match the file.